**Q: Claude ran a ripgrep search in PowerShell and Claude Code printed `Error: Exit code 1`. I'm a bit worried. Is my install broken?**

If the search simply matched nothing, it didn't fail and you don't need to do anything. In Claude Code's PowerShell tool, a `grep` or `rg` search with no matches can show this error when it is part of a longer command. When `rg` exits with code 1:

```powershell
rg foo | Out-Null   # shows the error
rg foo              # doesn't
```

One exception matters to skill authors. In a skill whose frontmatter sets `shell: powershell`, which runs its `` !`command` `` blocks in PowerShell, a command that shows this error when Claude runs it does count as failed.